**Questions and answers: protecting the prior model in Path B**

Path B belongs to step 7 of the `rfq-to-quote` skill in Claude for Manufacturing, a plugin from Anthropic. It builds an estimating model for a new part by adapting another part's model on file to match the customer's drawing.

*Who opens the prior model, and what does Claude do with it first?*
The user opens it in Fusion. Claude reads it without writing: name, reference, version, parameters, bodies, sketches and unsaved changes. Differences from the drawing are then listed in the form *parameter: prior value → drawing value, view and zone*. The procedure is `design-space-explore/reference/adapt-prior-model.md`, shared with the variants of the `design-space-explore` skill.

*Where do the changes go?*
They go into a copy saved as `<inquiry>_L<line>_<part>_R<rev>`. Claude confirms the copy is the active document before its first write.

*How is the result checked?*
An integrity check first establishes that the copy lists exactly what the prior model held. After the parameters are applied, Claude verifies the regeneration, reads the model back, runs the integrity check again and confirms that the prior model's version did not move.

*Can the estimator ask Claude to "just update the old model"?*
Claude declines in one line and saves as new. The prior model is never overwritten, edited in place or saved.

*How does the estimate record the relationship?*
It shows `origin: adapted_from_prior`, names the prior model and version in `base_model_ref`, and names the new document in `document_ref`.

*When is Path B abandoned?*
The line falls back to C2, a build from the drawing, if the prior model is not on file, is not found, will not open for the user or has unsaved changes. The same happens when a change is not one of its parameters, regeneration fails, or the read-back disagrees with the drawing.